**Q: I'm building my first long-running agent on the Claude API. What happens when the conversation gets too big for the model, and do I have to write my own summarizer?**

You don't have to. On long multi-turn tasks, the conversation can eventually outgrow the model's context window, and to keep going the earlier turns must be condensed into a summary that takes their place. The Claude API's compaction feature writes that summary for you. Writing it takes time, though, and the way you trigger compaction decides whether a user waits. Triggered at a token threshold, it adds the wait to the request that crosses the threshold. Triggered on demand and sent in the background, it holds up no turn.